A drone mapping company keeps every security control green on an office screen until an "ended" event arrives from Claude. One sign-off is well past its end date and still shows green.

The screen listens for `lapsed` activities, which the Activity Feed of Claude's Compliance API records when an attestation on the Security posture page ends automatically. That signal has three limits. An attestation of a manual control never gets a `lapsed` activity. Not every change that could end an attestation gets one. And not every end date that arrives gets an activity, so an integration should not wait for one.

For end dates, the screen can store `review_date` from `org_security_control_attestation_updated` activities, the UTC day on which the attestation is due to end, and compare it with today's date. For current results, the Security posture results endpoint is the place to look, though it can omit a control that an activity names.